An aquarium-care chatbot is about to switch to Claude Haiku 5.5, and its maintainer has drafted a long checklist of replay tests after hearing that old reasoning can be rejected. One question should come before any of them.

Claude Haiku 5.5 has preserved thinking, meaning the Claude API checks each replayed `thinking` block against the conversation that produced it. Step 0 of a preserved-thinking migration asks: does the harness (the code that builds requests) change earlier turns, the system prompt or the tool list? Indirect changes count too, such as a URL's bytes, an unpinned MCP tool list or a proxy.

The maintainer finds a fixed system prompt, two fixed tools and messages that are only appended, with no URLs, MCP servers or proxy involved. The answer is no, so the migration stops there, and the correct report says plainly that there is nothing to migrate.